**Q: We have a lot of applications and I've been running security programs for years. My instinct is to start with a single one that matters. Is that what the Anthropic and Tenex Cyber 101 workshop recommends?**

Yes, with one added condition. In its "Where to start" part, "Claude for Security Leaders: Cyber 101 Virtual Workshop with Tenex" explains why a team should begin with one important app that it can fix fast. Importance and speed of fixing both count in that choice. The same part of the workshop, which Anthropic runs with its partner Tenex, also covers the questions that decide which security finding goes first.